Setup normally keeps a certificate authority (CA) that it finds in storage for an MCP tunnel install in Claude Enterprise. So if an install was working and setup then added another CA, the stored one is gone. An Owner spots the extra CA in the tunnel's **Certificates** list, reached from **Organization settings > Tunnels** in claude.ai. Move the install onto that CA using OpenSSL 3, from the cluster for Helm or the first host for Docker Compose. The procedure is named "Switch to a CA that setup added", and research preview tunnels need release 3.0.0 or later to use it.